`case 404` and `case 429` are two typical branches of a switch on `apierr.StatusCode` in the Claude API Go SDK, where `apierr` is the unwrapped `*anthropic.Error`. The first indicates a bad model ID or resource and is not retryable. The second calls for backing off and retrying, with one exception: a 429 caused by a monthly spend cap is not retryable.

```go
switch apierr.StatusCode {
case 404:
    // bad model ID / resource
case 429:
    // back off and retry
}
```